**Q: How do I tell whether Anthropic actually accepted our tunnel's credentials? We just routed a Claude Enterprise MCP tunnel through the corporate HTTP proxy and I don't know what to look for.**

Look in the log of the tunnel client, the part of the tunnel stack that connects out to Anthropic, for the text `relay authenticated`. That line means Anthropic accepted the connect token, one of the tunnel's tokens. The same search applies on Helm and on Docker Compose.

Keep in mind what the line doesn't prove. A tunnel client without the forward proxy's address connects directly to Anthropic and still passes this log check. To confirm the path, run the client's `doctor` command and check that each `relay.anthropic.com` hostname has a `path` line naming the forward proxy.